`NoAnthropicRoleUnderAPath` blocks `s3:*` on a customer-held Enterprise Frontier Safeguards (EFS) bucket in Amazon S3 for any IAM role named `anthropic-efs-*` that sits under a path, in any account. It works alongside `OnlyThisStacksAnthropicRoles`, which refuses `anthropic-efs-*` roles unless they belong to the bucket's AWS account and are named `anthropic-efs-<role_digest>-*`, where `role_digest` is the 20-character value unique to the bucket's setup. Only path-less roles with that name and account get through both. Customers should therefore leave `anthropic-efs-` out of the name and path of their own roles that use the bucket, including the one that runs Terraform.